**User configuration in the MCPB Manifest Spec**

The user configuration part of the MCPB Manifest Spec is the reference for `user_config`, the `manifest.json` block from which Claude Desktop generates a settings UI for an MCP Bundle (`.mcpb`, a packaged local MCP server). It covers five topics: the full schema, configuration types, validation constraints, sensitive-data handling, and multi-select patterns.